Confirming that a newly distributed skill works in Claude for Government means giving Claude a task suited to that skill and checking that the skill gets used. One step may come earlier: a plugin set to **Members choose** is only offered to members, so the plugin containing the skill has to be installed before the test. The whole check is done from a member's perspective, in Claude Desktop.